Writing handlers for a library-catalog assistant, a developer wraps every browser action in one function that returns the text "done". She needs to know which actions call for a different kind of reply.

Claude's browser use tool (`browser_toolset_20260801` on the Claude API) sorts its member tools into three groups by result:

- `screenshot` and `zoom` are the only members that require an `image` block.
- The tab-management members `new_tab`, `list_tabs`, `switch_tab`, and `close_tab` return exactly one `browser_state` block, the block that reports tab details, with no text or image.
- Every other member returns a `text` block. It holds either a short acknowledgment such as `Clicked element ref_2.` or the member's output.

Her wrapper needs a branch per group. A click gets an acknowledgment, `read_page` gets the page's content as text, and `switch_tab` gets only the state block.